**Q: New to connectors here. If I add Daloopa to Claude, which tools come with it?**

There are three. A tool is a named function that a connector makes available to Claude, and the Daloopa listing on the Claude marketplace shows these:

- `discover_companies`
- `discover_company_series`
- `get_company_fundamentals`

Two of the names begin with `discover` and one begins with `get`. The last, `get_company_fundamentals`, matches the connector's stated purpose, which the listing gives as supplying financial fundamental data and KPIs (key performance indicators) with hyperlinks. According to the listing, Daloopa's data is drawn from SEC filings, investor presentations and any public financial documents, and each data point links to the document behind it.